A recruiter at a small staffing agency spends part of each afternoon searching the web for a candidate's background and then retyping what she finds into a Word template. Her colleague, who writes internal tools, wants a working example of an agent that does both halves of that job before he builds anything himself.

The Resume Generator demo fits this need. It lives in the `resume-generator` directory of the anthropics/claude-agent-sdk-demos repository and generates professional resumes using the Claude Agent SDK with web search capabilities. He gives it a name, the agent researches that person online, and the result is a 1-page resume in `.docx` format. From inside that directory he runs:

```bash
npm install
npm start "Person Name"
```

He replaces `Person Name` with the candidate's name.